Overnight, a landscaping company's agents produced planting plans and saved them to disk in their sessions. The database was then restored from a backup taken the previous afternoon. Agents are paused again, finished sessions are re-archived, and the developer is eager to switch everything on, expecting to collect the plans afterward.

Afterward is too late. In a self-hosted Claude Managed Agents restore, two groups of sessions lose their `/workspace` files after sandboxes start: the sessions that were just archived again, and the sessions that are newer than the backup. The overnight planting sessions belong to the second group.

The developer copies the `/workspace` files of both groups while sandboxes are still stopped. The copy comes after repeating the pauses, archives and deletes, and before setting the workspace retention value to `0` and starting workers and sandboxes.